`ListPlugins` and `ListSkills` are Claude Code tools that report what is enabled for your claude.ai account. `ListPlugins` lists the enabled plugins, and `ListSkills` lists the enabled skills. The two are available in the same sessions: each requires a cloud session or the desktop app, and neither is available on third-party providers.